The technical lead of a language-tutoring app hears that Anthropic lets organizations bring their own key for encrypting stored data. His developers call Claude from their backend code and also work in the Claude Console, and he wants to know whether both fall within the feature.

They do. Customer-managed encryption keys (CMEK) on the Claude Platform cover the Claude API and the Claude Console, and Anthropic's changelog lists the feature under the API account type. CMEK lets an eligible organization encrypt certain data at rest with a key it owns in AWS KMS or Google Cloud KMS, the two supported cloud key management services. Coverage does not begin automatically for his team. The organization first asks its Anthropic account team for access, and an admin then attaches a key to each workspace.